Limited networking that still permits package managers and MCP servers is configured on the environment in Claude Managed Agents. The flags `allow_package_managers` and `allow_mcp_servers` sit inside `networking`, beside `type: "limited"`. Sessions point at the finished environment by passing its `env_...` ID as `environment_id`. TypeScript code creates such a cloud environment with `client.beta.environments.create`:

```typescript
const environment = await client.beta.environments.create({
  name: "my-dev-env",
  config: {
    type: "cloud",
    networking: {
      type: "limited",
      allow_package_managers: true,
      allow_mcp_servers: true,
    },
  },
});
console.log(environment.id); // env_...
```